Sun-hee coordinates training at a bank that uses Claude Enterprise. In late June 2026 she wanted to ask a person at Anthropic about a problem, but she could only get AI support. She holds no administrative role and wasn't placed in any special group.

The Support contacts setting accounts for this. It was scheduled to take effect for all Claude Enterprise plan organizations on June 8, 2026. After that date, users who aren't designated as support contacts can only access AI support, which answers many common questions instantly. Support contacts are the members an organization chooses to let open tickets with Anthropic's human support team. If Sun-hee needs that access, a Primary Owner or Owner at the bank can designate a group that includes her in organization settings.